**Q: I'm new to hooks. I want to save the summary Claude Code writes whenever it compacts a conversation. Where do I find that text?**

Register a PostCompact hook, which Claude Code runs after compaction completes, and read the `compact_summary` field from its JSON input. That field contains the conversation summary the compact operation generated. A command hook receives the JSON on stdin. Alongside the common input fields, PostCompact adds `trigger` and `compact_summary`:

```json
{
  "session_id": "abc123",
  "transcript_path": "/Users/.../.claude/projects/.../00893aaf-19fa-41d2-8238-13269b9b3ca0.jsonl",
  "cwd": "/Users/...",
  "hook_event_name": "PostCompact",
  "trigger": "manual",
  "compact_summary": "Summary of the compacted conversation..."
}
```

Your script can write `compact_summary` to a log and store `trigger` next to it, so you can see later what set off each compaction.